“Couldn’t verify access” is the message that Claude Platform's Verification Portal can show while you link a cloud account, meaning an AWS account, a Google Cloud project or an Azure subscription. The first response is to wait one minute and click **Try again**, since the cloud provider may need that long to apply your setup. When a second attempt also fails, go through the likely causes printed below the message. The **Back to instructions** button brings the setup steps back on screen.